If an M5Stack device has been flashed but seems broken, the m5-onboard skill in the cwc-makers plugin calls for a hardware check that covers I2C, LCD, speaker and buttons. The same check answers a user who wants to learn what is on the bus or what the device is capable of. In both cases the script that the skill runs is `smoke_test.py`.